**First time setting up Inference hooks. A teammate told me to click "Rotate secret", but I only see "Generate secret". Am I on the wrong page?**

You're in the right place, and it's the same button. Under **Request signing** in the Inference hooks settings (Claude Enterprise), the label is **Generate secret** while your organization has no signing secret, and clicking it creates the first one. Once a secret exists, the button reads **Rotate secret** and replaces it.

Your AI security server uses the signing secret to verify signed requests. When you rotate later, be ready to copy the value, because the new secret is revealed a single time and the old one can no longer be retrieved.